`model` is the attribute of the `anthropic_beta_agent` data source that carries a Claude Managed Agents agent's model identifier and configuration. The data source belongs to the Anthropic Terraform provider. Four read-only fields make up the attribute: `id`, which names the model that powers the agent, along with `effort`, `inference_geo` and `speed`.

```hcl
output "model_id" {
  value = data.anthropic_beta_agent.example.model.id
}
```